A sales analytics app has Claude run code that cleans a spreadsheet and writes intermediate files before producing charts. Long jobs sometimes stop midway, and the developer wants the second request to work with the files that the first one already created.

In the Claude Messages API, such a stop appears as `stop_reason: "pause_turn"`, returned when the server-side loop that runs server tools reaches its iteration limit. The usual continuation, for requests without Resumable Messages (beta), appends the response's `content` unchanged as an `assistant` message and resends it with the same `tools` and no further user message.

One more field matters here. If the paused response includes a `container`, the continuation should also send that container's ID back, so that the turn keeps its files. This is the container reuse mechanism of the code execution tool. The app should therefore look for `container` on each paused response and carry its ID forward.